Someone running Claude Code on a direct Anthropic API connection can choose, as of version 2.1.281, whether auto mode uses the server-side classifier. A value of `1` opts in. A value of `0` opts out, and in that case the local classifier counts toward the user's usage. The setting that carries this choice is the environment variable `CLAUDE_CODE_AUTO_MODE_SERVER`, which 2.1.281 extended to cover direct API connections:

```bash
CLAUDE_CODE_AUTO_MODE_SERVER=0
```